After several rounds of prompt tuning, a travel-planning agent on the Claude API runs a web search for everything, including "thanks, that's all." Its test score is perfect, because every test asks a question that needs fresh information.

The eval lacks both-directions coverage, as Anthropic's eval health checklist calls it. An eval for "does the agent search when it should" also needs cases for "does the agent not search when it shouldn't." Without them, an always-search agent scores perfectly. One-sided evals produce one-sided optimisation, so tuning rewarded the habit the developer now dislikes.

The fix is to add cases in which searching is the wrong move and to grade the agent on holding back. The same pairing applies to refusals, tool use and escalation. If the travel agent is tested on handing a booking dispute to a human, it also needs cases it should resolve alone.